**Q: Our service runs on `AsyncAnthropic`. Do I use the same computer toolset base class as the sync examples?**

Use the async one. The Anthropic Python SDK has a separate base class for the beta `computer_toolset_20260801` when you work with `AsyncAnthropic`: subclass `BetaAsyncAbstractComputerToolset20260801` in place of `BetaAbstractComputerToolset20260801`. Its tools, such as `screenshot`, `left_click` and `type`, are `async def`, and so is `close`.

```py
class MyAsyncDesktop(BetaAsyncAbstractComputerToolset20260801):
    async def type(self, context, input) -> None:
        await self.backend.type(input.text)
```

The example assumes that `self.backend` is your own asynchronous connection to the desktop, since the SDK ships no desktop driver for either client.